**Choosing a route to Claude on AWS**

A team that runs on AWS has three ways to reach Claude models, and they differ in API shape, streaming format and operator.

| Route | What you call | Distinguishing trait |
|---|---|---|
| Amazon Bedrock, `bedrock-runtime` endpoint | `InvokeModel` and `Converse` APIs | AWS event-stream encoding |
| Amazon Bedrock, `bedrock-mantle` endpoint (Claude in Amazon Bedrock) | Messages API at `/anthropic/v1/messages` | SSE streaming |
| Claude Platform on AWS | An Anthropic-operated alternative to Bedrock | AWS Marketplace billing, typically same-day feature access |

Pick `bedrock-runtime` when your code works with `InvokeModel` or `Converse`. Expect the calls to look slightly different from calls made directly to the Claude API. On this endpoint you can use one of Anthropic's client SDKs, which support Bedrock, or go straight through an AWS SDK such as Boto3 for Python:

```bash
pip install "boto3>=1.28.59"
```

If you call `InvokeModel` through an AWS SDK, the `anthropic_version` field in the request body is yours to set. The API version `2026-10-21`, which the latest Anthropic SDK sends by default, is not applied to such requests.

Pick `bedrock-mantle` when the model you want is available there and you prefer the Messages API with SSE streaming over AWS event-stream encoding.

Pick Claude Platform on AWS when getting features early matters and billing through AWS Marketplace suits you. Anthropic operates it, and features typically become available on the same day. Teams that already use Bedrock have a migration guide to follow for the move.